Mei is adding a new request to her team's shared HTTP client, which keeps a table of the headers each call sends. She needs to know which ones belong in the row for looking up a Slack channel's Claude settings.

Claude Tag's Get Slack Channel endpoint, `GET /v1/organizations/claude_tag/slack_channels/{id}`, is a beta organization endpoint of the Claude API, and it accepts two optional headers. `anthropic-version` is a string, and `anthropic-beta` is an array of AnthropicBeta values. Anthropic's example request for the endpoint sends these values:

```
anthropic-version: 2026-10-21
anthropic-beta: experimental-claude-tag-2026-10-21
```

Mei can enter those two lines in her table to match the example call. That same example also sends the API key in an `Authorization: Bearer` header.